Who actually executes the command when an agent decides to run a script? A developer at a brewery-management software company asks this while planning an agent that tidies batch records and runs a conversion script over them.

In Claude Managed Agents, the answer for the file and bash tools of `agent_toolset_20260401`, the prebuilt toolset, depends on the environment type:

- **`cloud`:** Anthropic runs the file and bash tools on the session's container.
- **`self_hosted`:** the developer's worker supplies those tools and runs them.

If the brewery team picks `cloud`, reading records, editing them and running the script all happen on the session's container under Anthropic's operation. Picking `self_hosted` means the team takes on providing and running those tools. The toolset's two web tools fall outside this split: `web_search` and `web_fetch` run on Anthropic's servers in both environment types.